**Q: This is odd. My `canUseTool` callback in the TypeScript Agent SDK returns `allow`, yet the tool call gets denied. I only send about a dozen updates in `updatedPermissions`, though each has hundreds of rules. What's wrong?**

The rules count toward a limit. An `allow` result may carry at most 4,096 items in `updatedPermissions`, where each update is one item and so is every entry in an update's `rules` or `directories` list. A dozen updates with several hundred rules apiece can pass that total. Claude Code then treats the result as invalid and denies the tool call. You can confirm the cause from the denial message, which ends with:

`updatedPermissions may hold at most 4096 updates, rules and directories in all.`

Return 4,096 items or fewer to have the call allowed.